Oversized MCP responses in self-hosted Claude Managed Agents reach the model as errors. When an agent calls a tool on a Model Context Protocol (MCP) server and the response is more than 8 MiB, the self-hosted server refuses it. The model running the agent then reads an error in the place where the tool's result would have appeared.